**Message Batches, token counting, and threads don't mix**

Message Batches and token counting both reject the `thread` parameter, which enables the beta message threads feature of the Claude Messages API. They fail in different places. In a batch, the request item containing `thread` ends with an `invalid_request_error` that appears in the batch results. A token counting request containing `thread` gets a 400 error. A token count for a threaded conversation comes from counting the full conversation together with `system` and `tools`.